**The 400-Bundle limit in Claude Tag**

Once an organization has 400 or more Claude Tag Bundles, a request for another one is answered with status 400. Below that count, the request produces a Bundle that starts empty, with no grants and no attachment to anything. Bundles are the Claude Tag objects that can hold Plugins, repositories, credentials and domains. The request subject to this limit is Create Bundle in Anthropic's beta API, `POST /v1/organizations/claude_tag/bundles`.